Local redirect URIs, those on `localhost`, `127.0.0.1`, or `[::1]`, can be added to a live Sign in with Claude app (beta) without starting a review and without anything being on a proven domain. A redirect URI is the address that the browser returns to after sign-in. Removing or reordering URIs is treated the same way. If the app is already under review, however, any redirect URI change needs the homepage on a proven domain.